**First-day checklist for a Go or C# engineer joining a Claude in Microsoft Foundry project**

Claude in Microsoft Foundry serves Claude models through Azure. Work through these items before writing a request.

1. **Confirm the Azure subscription is active.** It is a prerequisite, and it is also where costs are managed. Claude usage in Foundry is billed in Claude Consumption Units through the Azure Marketplace.

2. **Check that you can open the Foundry portal** at https://ai.azure.com/.

3. **Get a role on the Foundry resource.** The resource holds the security and billing configuration. You need an Azure role-based access control (RBAC) role for it, such as Foundry User or Cognitive Services User.

4. **Decide whether to install the Azure CLI.** It is optional. Its use here is fetching Microsoft Entra ID tokens with `az account get-access-token`.

5. **Find out how the deployment is hosted.** A deployment is the model instance that you call through the API, and its hosting option is selected when it is configured. Hosted on Azure means that inference runs on Azure infrastructure. Hosted on Anthropic means that it runs on Anthropic infrastructure. Anthropic operates the service in both cases.

6. **Install the SDK package for your language.** For C#, the Foundry package is `Anthropic.Foundry`:

```bash
dotnet add package Anthropic.Foundry
```

For Go, fetch the `foundry` package of the Anthropic SDK:

```bash
go get github.com/anthropics/anthropic-sdk-go/v2/foundry
```

A Go service that authenticates with Microsoft Entra ID also needs the Azure Identity library:

```bash
go get github.com/Azure/azure-sdk-for-go/sdk/azidentity
```